A fitness studio's developer, Tunde, needs his React Native class-streaming app to note when each attendee arrives and leaves a Zoom Video SDK session. The Zoom plugin's minutes-calculation guide, in the anthropics/knowledge-work-plugins repository, offers a JavaScript `UsageTracker` class that records exactly these moments.

When the session is joined, `onSessionJoin()` saves the current time in `sessionStart`. Attendees live in a `Map` whose key is `user.id`. An arrival creates an entry with the name, the present time as `joinTime`, and `leaveTime` set to null; a departure fills in `leaveTime` if the entry exists.

```javascript
onSessionJoin() {
  this.sessionStart = new Date();
}

onUserJoin(user) {
  this.participants.set(user.id, {
    name: user.name,
    joinTime: new Date(),
    leaveTime: null
  });
}

onUserLeave(user) {
  const participant = this.participants.get(user.id);
  if (participant) {
    participant.leaveTime = new Date();
  }
}
```